The ChEMBL connector gives Claude access to EMBL-EBI's ChEMBL database of bioactive compounds, biological targets, and activity measurements. An individual Claude user connects it in three steps:

1. Navigate to Settings > Connectors.
2. Find "ChEMBL".
3. Click "Connect".

Organization owners on Team and Enterprise plans follow a different path, through Admin settings > Connectors, to add it for their team.